Following a morning of calls, an executive search consultant has impressions to record about a candidate, a client contact, a role and the client company. Tomorrow she will want to reread what was written. She asks whether Claude can file and retrieve these remarks in Manatal.

The Manatal plugin for Claude lists four tools, or named operations, for adding notes: `add_candidate_note`, `add_contact_note`, `add_job_note` and `add_organization_note`. All four kinds of remark from her morning therefore have a matching tool. For reading notes, the plugin's marketplace listing shows three: `list_candidate_notes`, `list_contact_notes` and `list_job_notes`. That means the candidate, contact and job notes each have both an adding tool and a listing tool, which covers her review of the candidate, the contact and the role the next day.